Adding AI on top of a fragmented set of security tools speeds up the fragments but leaves the gaps between them open, in the view of Damiano Bolzoni, CTO of the cybersecurity startup Kai. That reasoning lay behind Kai's founding bet to collapse and replace the stack in order to defend against AI-enabled attacks. Many security platforms carry architecture decisions from before the AI era, but Bolzoni said, "For us, there was no before," because Claude and frontier models already existed when Kai was conceived and built.